Cost per ticket, one of the common success criteria for support ticket routing with Claude or with any other method, is the average cost of resolving a single support ticket. Efficient routing should help push this figure down over time. Benchmarks vary widely, so the usual target is stated as a relative change: many organizations aim for a reduction of 10–15 percent once an improved routing system is in place.